An identity engineer at a property management firm runs the service that issues access tokens for the firm's maintenance API. A colleague tells him Claude can't file work orders and only reports HTTP 502 `injection failed`. He has been reading the maintenance API's logs without finding a cause.

The firm connected his service as an authorization server in Claude Tag's federated agent access. With that kind of connection, the error most often means the server answered Claude's grant, its request for an access token, with an error. The reason Claude reports doesn't say why.

The place to look is the authorization server's own log, at the `POST` to the token endpoint. He finds the entry from the time of the request, allowing for log delivery delay, and fixes the configuration that the refusal names.